**Checking cost before building on an unrecorded corpus**

A developer who wants to build a wiki from their own document folder, or from a tier such as `mini` or `full`, has no recorded cost to consult, because `core` is the only tier that was ever recorded. In those cases a list-price estimate is printed ahead of the build, and execution halts when the estimate exceeds the developer's budget. This check belongs to the notebook of the knowledge-wiki quickstart, the Claude Managed Agents example in anthropics/claude-quickstarts.